For a sailing club's tide-briefing app, a Java developer needs one call to Claude to carry a header and a URL parameter that have no builder methods. She is sketching a wrapper around the HTTP layer to inject them. The Anthropic Java SDK handles this on the params builder, where `putAdditionalHeader()` adds an undocumented header and `putAdditionalQueryParam()` adds an undocumented query parameter.

```java
MessageCreateParams params = MessageCreateParams.builder()
    .maxTokens(1024L)
    .addUserMessage("Write today's tide briefing")
    .model(Model.CLAUDE_OPUS_5_6)
    .putAdditionalHeader("Secret-Header", "42")
    .putAdditionalQueryParam("secret_query_param", "42")
    .build();
```

Afterward, `params._additionalHeaders()` and `params._additionalQueryParams()` give access to what was added. A value passed this way can replace one that the client sets, such as a header, so these methods are for trusted input data only. Fixed strings in her own code qualify, and text typed by the app's users does not.